**Q: Our MCP server sits behind the company firewall. Can an agent get to it?**

Yes, through MCP tunnels. In the Model Context Protocol (MCP), an application makes its tools and data available through an MCP server, and an AI agent connects to that server with an MCP client. Anthropic's article "What is Model Context Protocol? Connect AI to your world" states that agents can also reach MCP servers behind an organization's firewall, and it names MCP tunnels as the means. An agent's reach therefore covers such internal servers in addition to the thousands of MCP servers built by the community.